**The echo list and its two exceptions**

`user.message`, `user.interrupt`, `user.tool_confirmation`, `user.tool_result`, `user.custom_tool_result` and `user.define_outcome` are echoed on the event stream of a Claude Managed Agents session (`GET /v1/sessions/{id}/events/stream`) after a client sends them. Two situations break the pattern. A `user.tool_confirmation` does not come back when the call it targets closed first. A `user.interrupt` sent while the session is paused at its budget is accepted, ignored and never shown.